Is only the first call of the morning slow, with later Claude API calls arriving at normal speed? That pattern, a slow first request after a quiet spell, is handled within prompt caching by three options: sending keep-alives, choosing a longer cache duration, or pre-warming the cache. Check the traffic pattern and the prefix length before paying for any of them, because each one is billed, and a workload with a short prefix or steady traffic gets no benefit.